**We want Claude Tag sessions to call our billing service. I assumed that a Bundle credential gets handed to the session so it can authenticate by itself. Is that how it works?**

No, the session doesn't receive the secret. A Claude Tag Bundle credential is a secret that a Bundle holds for an outside service, such as your billing API. When a session sends a request to that service, Claude Tag adds the credential to the request. The secret is not given to the session.

In the Claude API's beta Claude Tag organization API, such a credential is represented by a `BetaClaudeTagBundleCredential` object. That is the object you get from `GET /v1/organizations/claude_tag/bundles/{bundle_id}/credentials/{credential_id}`, and that response leaves the secret out too.